**Users install plugins mid-chat, so I can't predict the schemas. Am I stuck starting a new conversation?**

*Python, Claude Fable 5.2, Claude Platform on AWS.*

No. The beta header `inline-tools-2026-09-15` enables mid-conversation tool changes both by reference (naming a tool declared in `tools[]`) and by value (sending the whole definition). It covers the Claude API, Claude Platform on AWS, Claude Models on Google Cloud (Anthropic managed) and Microsoft Foundry. On those platforms, append a system message like this to `messages`:

```python
{"role": "system", "content": [
    {"type": "tool_addition", "tool": {"type": "tool_definition", "definition": {...}}},
]}
```

During the beta, the computer use and browser use tools can't be defined by value: declare them in `tools` and add them by reference. Bedrock Mantle and Vertex lack this header and offer only the by-reference `mid-conversation-tool-changes-2026-07-01`.